**What `allowedAdminConsoleOrgUUIDs` refuses and allows**

`allowedAdminConsoleOrgUUIDs`, a managed setting that names an admin's organization, makes Claude Code refuse a sign-in to another organization that's managed in the Enterprise Admin Console. It doesn't refuse claude.ai logins, Claude Console logins, or API keys. So while a developer isn't signed in to the admin's organization, another organization's server-managed settings can arrive. They can come through a login to a Team or Enterprise organization, or through a login or API key of a Claude Console organization.